Broken formulas, balance sheet imbalances, hardcoded overrides, circular references and logic errors are five faults that an analyst may want found in a financial model. Anthropic's Claude for Financial Services repository on GitHub, anthropics/financial-services, has a slash command that tells Claude to audit a model for these five categories. It sits in the financial-analysis vertical plugin, takes the path to an .xlsx model file as its argument, and is called `debug-model`.